Interactive inputs in Claude don't involve third-party services. That sets them apart from two other kinds of visual and interactive content: maps and weather content is powered by Google Maps, and image results are powered by Bing Image Search. Those two share some data with Google or Bing when active, whereas interactive inputs use neither provider.